An `agents.update()` that changes `workflows` in a Claude Managed Agents (beta) agent's `multiagent_20261001` block alters the agent, not the sessions already created from it. The `workflows` member decides whether dynamic workflows are available, meaning whether the agent can write workflows and start runs. Each session copies that setting from the agent at creation. Enabling or disabling it afterward shows up in sessions created later, while existing sessions hold on to the value they copied.